Museum staff queue thousands of artifacts, and each one starts a fresh Claude API agent conversation with the same long cataloguing guidelines. The developer enabled automatic caching only, and the savings disappointed.

Automatic caching amortizes its cost only within one conversation, and used alone it can be a pure surcharge in some cases. Many independent conversations sharing one static prefix call for an explicit breakpoint, a `cache_control` marker the developer places at the end of the stable content. Explicit breakpoints also fit when layers of the prefix change at different rates.

For agent loops like this one, the robust shape uses both: one explicit breakpoint on the static guidelines, plus top-level automatic caching for the growing tail. In the worked example in Anthropic's cookbook, one explicit breakpoint on the static system prefix roughly halved cost per task across a queue of independent tasks.